**Why an SSH clone or a hook's network call is blocked on a self-hosted runner**

An SSH clone, a network call made by a lifecycle hook, or a push the runner makes using your own git credentials can be blocked on a Claude Code self-hosted runner. This traffic bypasses the self-hosted Agent Proxy and runs as the runner's user, which puts it under the runner egress rule. Be careful with exceptions, since sessions gain access to any host you allow. On a runner that doesn't register directly, fetches from Anthropic-managed git at the Anthropic API can use the proxy.